Specter, a plugin in the Claude marketplace for discovering and researching companies, founders and investors, includes three tools whose names begin with `get_investor_`. They are named for an investor's profile, funding rounds and interest signals:

```
get_investor_profile
get_investor_funding_rounds
get_investor_interest_signals
```

Specter's listing also says the plugin helps users spot emerging investor interest, using its proprietary data and live signals.